A product counsel at a mid-sized company answers the same kinds of legal emails every week and wants first drafts from the team's approved wording, without a form letter going out on a matter that needs real judgment.

The Legal Productivity Plugin in Anthropic's GitHub repository anthropics/knowledge-work-plugins has a skill for this, called legal-response:

```
/legal-response [inquiry-type]
```

It generates a reply to a common legal inquiry from configured templates and customizes it with specific details. It also has built-in escalation checks for situations that should not get a templated reply.

The skill states its own limit: it assists with legal workflows but does not provide legal advice. Generated responses should be reviewed by qualified legal professionals before being sent, especially for regulated communications. The counsel therefore still reviews each draft before it leaves.